**The `ListConnectors` warning in estate-and-tax-brief**

`ListConnectors` is a tool that the estate-and-tax-brief skill, in Anthropic's Claude for Financial Advisors plugin, warns Claude not to take at face value. The skill says it can answer "No installed connectors found" even in a session with several live, working connectors, and that in some clients it renders a user-facing card instead of returning data. An empty result therefore means unknown, never "nothing is connected". When a system's tools aren't in Claude's own tool list, the skill directs it to `ToolSearch` by the system's own name.